**Reading a customer's EFS status reliably**

A customer's Enterprise Frontier Safeguards (EFS) status can look absent simply because of how the user profile was requested. The status lives at `programs.efs` (`Programs.Efs` in C# and Go), and a response that omits `programs` can't show it. For a dependable read on Claude Platform, fetch the individual profile and drop every beta whose name begins with `user-profiles-`, as some of them exclude that field.